**Additional features of the Firecrawl plugin for Claude**

Firecrawl, a web data plugin in the Claude marketplace, does more than search the web and extract content, according to its listing. The listing names five further things that it supports:

- browser interactions
- multi-page crawls
- structured research jobs
- website change monitoring
- account credit-usage checks

These five follow the plugin's main uses in the description, which are web search, page and document extraction, discovery of structured data providers, and research in developer documentation and scientific papers.